**A balance that remains but can't be spent**

Someone who ends a Pro, Max, or Ultra subscription to Claude with prepaid funds left over still has that balance on the account. The money isn't paid back on cancellation, and the balance can't be used without an active paid plan. These funds are usage credits, the pay-as-you-go option for continuing past a plan's session or weekly limits. Cancellation differs from deleting the account, which forfeits whatever usage credits remain.